Kwame keeps four Claude conversations open as editor tabs while he builds a mobile game's backend. His habit is to click through all four every minute to see whether anything needs him, which breaks his concentration.

The Claude Code VS Code extension already signals this on the tabs themselves. Each conversation's tab has an icon, and a colored dot on that icon tells him when going back is worthwhile:

* **Blue** means Claude is waiting for his permission.
* **Orange** means Claude finished while that tab was hidden.

So when the leaderboard conversation shows a blue dot, Kwame switches over to approve or reject what Claude is asking to do. When the matchmaking conversation turns orange, he knows a completed response is ready to read, and he can look at it once he reaches a good stopping point.